Tunnel credentials are the three expiring items that a Claude Enterprise MCP tunnel stack relies on: a connect token, a server certificate, and a certificate authority (CA). The expiry of any single one makes requests through the tunnel fail, so each needs a reminder of its own. The exact list of dates to track follows from the certificate option that the install uses: a setup token, your own CA, or your own server certificate.